Chloe's game studio has an old in-house helper function that everyone agrees is risky, and she wants Claude Code warned whenever it writes a call to it. Meanwhile, the built-in `pickle` warning annoys her tools programmer, who asks to switch off just that one.

The Claude Code security-guidance plugin allows the first request but not the second. Each of its three review layers (per edit, end of turn, and commit or push) can be extended with custom rules. For the per-edit pattern check, Chloe adds her own patterns in a `security-patterns.yaml` file.

Built-in checks cannot be removed individually, so the `pickle` pattern can't be dropped alone. Each layer can be disabled independently, but turning off the per-edit layer removes that entire check. The programmer decides to keep it, since each warning fires only once per pattern per file per session.